**Can an older or smaller model avoid mid-stream refusals?**

*I figured classifier stops were something only the newest big models have. If I route traffic to Claude Sonnet 4.6 or Claude Haiku 4.5, can I drop the handling?*

No. Streaming refusals, in which a safety classifier stops a response while it streams, aren't tied to particular models. Every platform that lists them does so for all models, in the Messages API (Available) and in Managed Agents (beta on the Claude API and Claude Platform on AWS). The supported list includes `claude-sonnet-4-6` and `claude-haiku-4-5-20251001` next to `claude-opus-5-6` and `claude-fable-5-2`.

Keep the check whichever model you choose. In the Messages API, look for `stop_reason` `"refusal"`. In Managed Agents, look for `"refusal"` in `stop_details.type` or `stop_reason.type` on `session.status_idle`.